**Making one MCP tool differ from the default**

A single MCP tool in the beta Claude Managed Agents API can be configured differently from the `default_config` setting. The override names the tool in a required `name` of 1-128 characters, then optionally sets `enabled`, `permission_policy` or both, and those values take precedence over the default. The example turns off a tool with a placeholder name. This override object is `BetaManagedAgentsMCPToolConfigParams`.

```json
{
  "name": "example_tool",
  "enabled": false
}
```